Sampling parameters and prefill are both off limits in Messages API requests to Claude Sonnet 5.6. The sampling parameters are `temperature`, `top_p`, and `top_k`, and all three must be omitted. Prefill means ending `messages` (named `Messages` in the C# and Go SDKs) with a prefilled assistant turn, which a request must not do. Including either one can return a 400 error.